An agent in Claude Managed Agents that needs to replace one string with another inside a file uses the `edit` tool. Putting a file onto the local filesystem is the job of `write`. For running commands in a shell session, the tool is `bash`. All three ship as part of the prebuilt toolset `agent_toolset_20260401`.